Kwame teaches a weekend programming workshop and has built a Claude Code plugin for his students. Some of the lab computers have neither git nor npm installed. He can put a zip file on the course website, and he wants everyone to install exactly the build that he tested.

The `archive` plugin source, added in Claude Code 2.1.224, covers this case. A plugin source is where Claude Code gets a plugin from, and `archive` installs plugins from a zip over HTTPS. It works without git or npm, so the missing tools are no obstacle.

For the second wish, the `archive` source offers SHA-256 pinning, which ties the install to a file with a particular hash. Pinning is optional. Kwame can serve the zip over HTTPS and pin the hash of his tested build, provided that the lab computers run 2.1.224 or later.